An eighth-grade history teacher wants lined space for a written argument, while the fourth-grade teacher down the hall asks why her math pages come out without handwriting lines when her reading pages have them.

Both questions concern the `answer_box` block, the writing space after a task in `lesson.json`, the content file of the `k12-lesson-plan-creation` skill in anthropics/k12-teacher-skills. K-5 boxes draw ruled handwriting lines, except in math, which defaults to open space. That explains the fourth-grade pages.

The `ruled` field sets the surface explicitly. `ruled: true` draws lines at any grade and is the surface for answers made of composed sentences, so the history task uses it:

```json
{"type": "answer_box", "ruled": true}
```

`ruled: false` gives open space for drawing or model-sketching, which suits a science task where students sketch a model:

```json
{"type": "answer_box", "ruled": false}
```